**My MCP client has one display-label helper for everything: show `title`, otherwise `name`. That's correct across the board, right?**

Almost, but tools need a special case. The general rule in the Model Context Protocol (MCP) 2026-07-28 schema is the one you implemented: `title` is the human-readable label, and `name` should be displayed when `title` is not provided. That holds for a `Resource`, for instance.

A `Tool` is the exception. When a tool has no `title`, its `annotations.title` should be given precedence over `name`, if `annotations.title` is present. Your helper therefore needs one more step for tools. Use `title` if it exists, then check `annotations.title`, and fall back to `name` only when both are missing.